# Worked example: commands that land in the wrong AWS region

Suppose a developer deploys Anthropic's archived riv2025-long-horizon-coding-agent-demo project and the `make` commands run against an unintended region. The repository's LEARNINGS.md documents this problem, using placeholders for the regions.

The developer's shell contains:

```bash
export AWS_REGION=<WRONG_REGION>
```

The Makefile contains:

```makefile
AWS_REGION ?= <TARGET_REGION>
```

The `?=` operator assigns a value only when the variable is not already defined, and an exported shell variable counts as defined. The Makefile line therefore does nothing, no warning appears, and all commands use `<WRONG_REGION>`. An `export AWS_REGION` statement at the top of the project's Makefile made this worse by passing the possibly wrong value on to every subprocess. LEARNINGS.md describes the combination as a "sticky" leak that is extremely hard to diagnose.

It recommends three changes:

1. Delete `export AWS_REGION` from the Makefile's top level.
2. Hold the target region in a separate internal variable that is not exported, such as `CF_REGION`, and pass it explicitly only where it is needed.
3. State in the README that deployers must run `unset AWS_REGION` or override the variable on every `make` invocation.

An override looks like this:

```bash
make deploy-infra AWS_REGION=<REGION>
```

The project's GitHub Actions side had its own region problem, caused by a literal value. In `deploy-infrastructure.yml`, the top-level `AWS_REGION: us-east-1` was the only hardcoded value the audit found, while bucket names and role ARNs appeared to come correctly from `${{ vars.* }}` or `${{ secrets.* }}`. The recommended replacement is `AWS_REGION: ${{ vars.AWS_REGION }}`.